**Errors from forcing a tool call after an upgrade to Claude Sonnet 5.6**

A request that forces a tool call fails on Claude Sonnet 5.6, so six of the seven starting models have a fix to make. Those six are Claude Haiku 4.5, Claude Haiku 5.5, Claude Sonnet 4, Claude Sonnet 4.5, Claude Sonnet 4.6, and Claude Sonnet 5. Their Messages API code drops forced tool use and relies on strict tools together with `auto`. For the seventh, Claude Sonnet 5.5, the checklist has no such item.